A file called `Nike_Q2_FY24_Earnings_Update.docx` shows the company first, then the quarter after a "Q", then the year, then the words Earnings_Update, all joined by underscores. It is the sample filename for the pattern `[Company]_Q[Quarter]_[Year]_Earnings_Update.docx`, which governs the name of the report produced by the earnings-analysis skill in the anthropics/financial-services repository.